**Silencing Claude Tag across an organization's Slack channels**

Stopping Claude Tag in channels throughout an organization takes one switch on the **Slack** page's **General** tab, and the outcome depends on which label appears. In one version, all channels of all connected workspaces go silent when it's turned off; that label is **Respond in channels**. In the other, Claude keeps answering in any workspace or channel that has its own switch turned on and stops elsewhere; that label is **Respond in all channels**.